Tomasz maintains a dozen small server scripts that call Claude for a marketing agency. Each one begins with a home-made helper that looks up the API key in the environment and passes it along, and he is tired of copying that helper from file to file.

With the Anthropic SDK for TypeScript (`@anthropic-ai/sdk`), the helper is unnecessary. The `apiKey` option of the `Anthropic` client defaults to `process.env['ANTHROPIC_API_KEY']`, the value of the `ANTHROPIC_API_KEY` environment variable. The explicit form looks like this:

```js
import Anthropic from '@anthropic-ai/sdk';

const client = new Anthropic({
  apiKey: process.env['ANTHROPIC_API_KEY'], // This is the default and can be omitted
});
```

Since that line only restates the default, Tomasz can delete it along with his helper. The condition is that the machine running the scripts has the variable set under exactly the name `ANTHROPIC_API_KEY`.